# Code review: a Claude Code GitHub Action step

A teammate proposes this step for the Claude Code GitHub Action, which runs Claude Code in GitHub Actions workflows:

```yaml
- uses: anthropics/claude-code-action@v1
  with:
    anthropic_api_key: ${{ secrets.ANTHROPIC_API_KEY }}
    github_token: ${{ secrets.GITHUB_TOKEN }}
    settings: ".github/claude-settings.json"
```

**Comment 1, blocking: the `github_token` line.** GitHub doesn't trigger workflows on commits made with the default `GITHUB_TOKEN`. With this line in place, our CI won't run on the commits that Claude pushes. The input is optional. It sets the token for GitHub operations, and leaving it out makes the action authenticate as the Claude GitHub App. Please delete it. A custom app token would be the other acceptable fix.

**Comment 2, requested: nothing caps the run.** Add `--max-turns` through `claude_args`, the input for Claude Code CLI arguments, so iterations are limited. I'd also like a workflow-level timeout against runaway jobs and GitHub's concurrency controls to limit parallel runs. These limits lower both costs of a run, the GitHub Actions minutes and the API tokens.

**Comment 3, approved: the `settings` line.** A path is valid here. This optional input takes Claude Code settings either as a path to a settings JSON file or as a JSON string, so we could inline them if we preferred.

The revised step:

```yaml
- uses: anthropics/claude-code-action@v1
  with:
    anthropic_api_key: ${{ secrets.ANTHROPIC_API_KEY }}
    settings: ".github/claude-settings.json"
    claude_args: "--max-turns 5"
```